**Writing a pre-launch review checklist. Beyond our BAA, what should reviewers read before PHI goes through a Claude API feature?**

Keep the signed Business Associate Agreement (BAA) at the top, since it's the official source of truth for covered features. Then add three items:

- **HIPAA Implementation Guide**, at `trust.anthropic.com/resources`: which features are covered, with detailed configuration and compliance requirements.
- **Feature eligibility table:** whether each feature it lists is eligible for HIPAA readiness.
- **PHI handling guidelines:** features that restrict where protected health information (PHI) can appear.

The third item catches a different kind of problem. With structured outputs or tools using `strict: true`, for instance, PHI must stay out of JSON schema definitions, including property names, `enum` values, `const` values and `pattern` regular expressions.